# What Manual mode asks about in Claude Code

Claude Code controls access through permission rules and permission modes. A rule pre-approves, denies, or requires approval for a specific action. Rules don't form a closed allowlist: an action that matches no rule can still run, depending on settings such as the session's permission mode.

Manual mode sorts tools into tiers, and each tier has its own approval requirement.

**Read-only tools.** File reads and Grep run without a prompt as long as they stay within the working directory and additional directories.

**File modification.** Editing or writing a file needs approval. Some files are exempt, such as Claude Code's own plan files and auto memory files.

**Bash commands.** Shell execution needs approval unless the command belongs to a built-in set of read-only commands.

**Web access.** WebFetch asks first, except for a built-in set of preapproved documentation domains. WebSearch asks first as well.

The tiers also differ in how long the answer "Yes, and don't ask again" lasts. A Bash approval is permanent for that repository and command. A WebFetch approval is permanent for that repository and domain, and a WebSearch approval is permanent for the repository. File modification is the exception: that approval expires when the session ends and isn't written to a settings file. A developer who approves `npm test` and file edits this way on Monday finds on Tuesday, in a new Manual mode session, that the test command is still approved while edits prompt again.

These requirements describe Manual mode only. Other permission modes change which tools prompt, and in auto mode a classifier reviews actions in place of the user.